**Q: My app is built on the Claude Code SDK, and I hardcode which models get an effort selector. Can I read that from the SDK instead?**

You can. In Claude Code 2.1.49 (February 19, 2026), SDK model info began including three fields so that consumers can discover model capabilities:

```
supportsEffort
supportedEffortLevels
supportsAdaptiveThinking
```

For your selector, `supportsEffort` covers whether a model supports effort, and `supportedEffortLevels` covers which levels it supports. The third field, `supportsAdaptiveThinking`, does the same job for adaptive thinking. Reading these from model info replaces a hand-maintained table of models. All three fields were added together in 2.1.49, so earlier versions did not include them.